**`CLAUDE_CODE_POWERSHELL_RESPECT_EXECUTION_POLICY`**

`CLAUDE_CODE_POWERSHELL_RESPECT_EXECUTION_POLICY` is a Claude Code environment variable that, when set to `1`, removes `-ExecutionPolicy Bypass` from the PowerShell processes Claude Code spawns for tool calls, hooks, and status line commands. Those processes then follow the machine's effective execution policy. Without the variable, Claude Code passes the bypass at process scope. Group Policy `MachinePolicy` and `UserPolicy` are never overridden by that bypass, whichever way the variable is set.

```powershell
$env:CLAUDE_CODE_POWERSHELL_RESPECT_EXECUTION_POLICY = "1"
claude
```